Naming a browser in a Claude Cowork request changes what happens when it can't be reached: Claude reports it as unavailable and asks before switching to the alternative. A request that just calls for a browser in general gets no such question. Claude mentions that the user's first choice is offline and carries on in the other browser. This fallback applies in Team and Enterprise organizations that have enabled both the built-in browser and Claude in Chrome, when the user's Preferred browser isn't available.